**Served, but members still cannot use the plugin**

After creating a plugin through the Claude Enterprise Plugins API and serving a version, you may find that members do not have it. Serving selects a version, and it grants no access. Access depends on the installation setting, which a newly created plugin takes from the default of its marketplace. If nobody has set a default for that marketplace, the inherited value is `not_available`.